Getting every Claude Code subagent, teammate, and workflow agent onto a single model takes more than `CLAUDE_CODE_SUBAGENT_MODEL`. That variable is only a default, and it loses to an agent definition's `model` field and to a model Claude supplies when spawning the agent. To change that order and force one model onto all of them, run v2.1.257 or later and set `CLAUDE_CODE_SUBAGENT_MODEL_FORCE` to `1`.

```json
{
  "env": {
    "CLAUDE_CODE_SUBAGENT_MODEL_FORCE": "1"
  }
}
```